**How do I allowlist a second org's API keys on the self-hosted Agent Proxy?**

Set the `SELF_HOSTED_AGENT_PROXY_EXTRA_ALLOWED_ORG_IDS` environment variable. It takes a comma-separated list of Anthropic organization IDs, each given in full as a UUID, whose API keys programs in sessions can use. Make the change on every copy of the proxy you run, and restart the proxy so that it reads the new value.

Be careful about what you list. Once an organization is in the variable, every session behind the proxy is able to send data to it, so include only organizations that you control. Even with an organization listed, certain calls made with its key can still fail.